To keep its chat history tidy, a meal-delivery support bot stores only the text of Claude's replies. That shortcut removes the record of which order lookups Claude requested, so the bot's answers to them have nothing to point at.

In a manual agentic loop on the Claude API, Claude requests a tool with a `tool_use` block in `response.content`, and your code answers with a `tool_result`. Two rules keep them paired. On each turn that continues the loop (`tool_use`, `pause_turn`, or `compaction` if you set `pause_after_compaction`), append the full content so the `tool_use` blocks are preserved. In Python:

```python
messages.append({"role": "assistant", "content": response.content})
```

Then make sure every `tool_result` includes the `tool_use_id` of the call it answers. If Claude looks up two orders in one turn, each result carries its own call's ID.